**Fixing `tool_schema_changed` and `tool_set_changed`**

`tool_schema_changed` and `tool_set_changed` are prefix breaks that the Claude API reports under preserved thinking, the first for an edited tool definition and the second for a plain tool added or removed. Either one invalidates `thinking` blocks produced earlier on a model that runs the prefix check, such as Claude Fable 5.1. The fix has two parts. Freeze the text of each tool for the life of the conversation, and add or withdraw tools by reference.